A deterministic setup, in an eval of a Claude application, pins seeds, sorts anything whose order matters, and uses the sampling parameters intended for production. It guards against four sources of run-to-run variance that are unrelated to the system under test: unseeded randomness, unordered iteration that reaches the model or the grader, timestamp-dependent paths, and stochastic simulators without a fixed seed.